A hotel group's digital analyst manages properties in Spain, Germany and Japan. He suspects the group does well in ordinary search listings but is seldom named in answers written by AI, and that the gap differs from country to country. A single blended number would hide what he wants to see.

The Conductor MCP server, available as a plugin in the Claude marketplace on claude.com, keeps the two apart. Its listing states that it differentiates between traditional SEO results, meaning results on traditional search engines, and AI-generated responses. The listing also says it allows comparison across locations and languages. After choosing "Add to Claude" on the Conductor page, the analyst can frame his request along both lines: traditional results against AI-generated responses, and one location or language against another. The underlying data is Conductor's proprietary metrics on a brand's visibility, sentiment and rankings.